Online JWT decoders are the wrong tool for inspecting the identity token that Idira Secure Workload Access gives a workload calling the Claude API, since that token is a live credential. Inspect it in the workload's own environment instead: enter the application container with `kubectl exec` on Kubernetes, or act as the workload's user on a VM or bare-metal host. The token in question, exchanged through Workload Identity Federation, is the JWT-SVID.